A Safety Case can close without its file stating why, which may leave a reviewer wondering whether the team's findings ever arrived. They may well have: in the Enterprise Frontier Safeguards beta, Anthropic can hold your response to an investigation request while the file in your Case bucket records no reason. Don't conclude from the gap alone that the response was lost. In the JSON, this situation appears as `status.reason` set to `null` alongside a `status.type` of `closed`.